Traffic to a concert-ticket help assistant spikes whenever a sale opens. The developer plans to pay for quicker output from the Claude API and, on any 429 rate-limit error, resend the request at normal speed.

The paid option is fast mode, set with the `speed` field on a request, which runs the same model for more money. Before adopting it, check five things in its current documentation:

- what it speeds up
- how it is rate-limited
- what the price multiplier applies to
- what it can't be combined with
- whether fast and standard speed share cached prefixes

The last item decides how the fallback behaves. A cached prefix is the start of a prompt held in the prompt cache. If the two speeds don't share prefixes, falling back to standard speed on a 429 is also a cold cache, and uncached input adds to first-token time. Plan for 429s before the next sale.